**`response.content[0].text` won't compile, and I want to save the reasoning too**

*My TypeScript service stores Claude API output in two database columns, one for reasoning and one for the reply. Is there a `response.thinking` field somewhere?*

Both parts arrive inside `response.content`. With thinking enabled, that array holds `thinking` blocks alongside `text` blocks. It is a discriminated union, so TypeScript rejects `.text` until you narrow on `block.type`. Reasoning is in `block.thinking` and the answer is in `block.text`:

```typescript
let reasoning = "";
let reply = "";

for (const block of response.content) {
  if (block.type === "thinking") {
    reasoning += block.thinking;
  } else if (block.type === "text") {
    reply += block.text;
  }
}
```

On Fable 5/5.1/5.2, Mythos 5/5.1/5.2, Opus 4.7+ and Sonnet 5+, the reasoning column stays blank unless the request's `thinking` object includes `display: "summarized"`.